CloudFormation, Terraform, and your own tooling are the three routes for creating the AWS resources behind customer-owned storage on Amazon S3, part of Enterprise Frontier Safeguards (EFS, in beta). The first deploys a stack and the second applies a Terraform file, and in both cases one file creates the bucket, its KMS key, and the IAM roles. With your own tooling, you create each resource yourself and build from the CloudFormation template. Every route begins at the **Create in AWS** step of the Claude Console's **Connect storage** dialog.